# Sending the second request: new turn or continuation?

After a Messages API response that used the beta advisor tool, the next request either opens a new turn or finishes a paused one. The advisor tool lets the executor model, here `claude-sonnet-5`, consult an advisor model, here `claude-opus-5-6`. Both cases begin by appending the full response content. They differ in whether a user message follows.

```python
client = anthropic.Anthropic()
tools = [{"type": "advisor_20260301", "name": "advisor", "model": "claude-opus-5-6"}]
messages = [{"role": "user", "content": "Build a concurrent worker pool in Go with graceful shutdown. Keep it brief."}]

def send():
    return client.beta.messages.create(
        model="claude-sonnet-5",
        max_tokens=16000,
        betas=["advisor-tool-2026-03-01"],
        tools=tools,
        messages=messages,
    )

response = send()
messages.append({"role": "assistant", "content": response.content})

# Continuation: nothing is added after the assistant message
while response.stop_reason == "pause_turn":
    response = send()
    messages.append({"role": "assistant", "content": response.content})

# New turn: a user message follows
messages.append({"role": "user", "content": "Now add a max-in-flight limit of 10."})
response = send()
```

The Python loop covers a pause in which the advisor's `server_tool_use` block has no result yet. That block stays in the appended message, and neither a user message nor a `tool_result` block is required. The API performs the outstanding call and the executor picks up its turn in the new response. A `while` loop fits because a resumed turn may pause once more.

The last two statements form an ordinary follow-up, using the same model, header and `tools` list as the first request.

This listing does not enable Resumable Messages, a separate beta feature. A request that does enable it continues from `pause_turn` with the resumption token instead, and a continuation with the feature enabled but no token can be answered with a 400 error.